When a trial uses multi-dose vials, the protocol should state how stable the product is and when it expires after first use, such as after the seal has been broken. That instruction applies on top of the general storage and stability needs of both the study intervention and the control product, including light protection, temperature and humidity. The NIH-FDA Phase 2 and 3 protocol template, bundled with the clinical-trial-protocol skill in Anthropic's anthropics/healthcare GitHub repository, collects all of this in Section 6.2.3, Product Storage and Stability.